People who use Anthropic's commercial products, such as Claude for Work or the Anthropic API, do not currently have Anthropic's automated interview tool available in those products. The plans that this research survey tool does run on are Claude Free, Claude Pro and Claude Max. The tool with this availability is Anthropic Interviewer, which is powered by Claude.